Ctrl+L and Cmd+K in Claude Code's fullscreen mode always just repaint as of version 2.1.238, which removed the double-press `/clear` shortcut. The same release changed two MCP commands:

```bash
claude mcp list
claude mcp get
```

Both now show disabled servers as `⊘ Disabled` instead of connecting to them for a health check.